**I turned off spinner tips, but a plugin is still pinned in Discover. Bug?**

I set `spinnerTipsEnabled` to `false` in Claude Code, expecting every plugin relevance suggestion to vanish.

That's expected behavior. Claude Code suggests a marketplace plugin whose relevance signals match your session in three places: a spinner tip, a session-start notification, and a pin at the top of the `/plugin` Discover tab. Setting `spinnerTipsEnabled` to `false` at the user or project level stops the first two. A `spinnerTipsOverride` with `excludeDefault`, which replaces the built-in tips, stops the same two. Neither setting touches the Discover-tab pin, so a matching plugin that you haven't installed stays at the top of that list.